Having zero data retention in place is a reason to pause before adopting Claude Opus 5.6, and so is reaching Claude through a cloud platform. In either case, the model-specific data retention requirements are the first thing to check. An organization that isn't eligible to use this model with zero data retention needs 30-day data retention, and on the Claude API a request to `claude-opus-5-6` that falls short of that requirement gets a 400 error.